Rosa runs a landscaping company and is thinking of moving her books to different accounting software. She worries that the month-end routine she does with Claude only works with the package she uses now.

The month-end-prep skill in Anthropic's Small Business plugin, published in the GitHub repository anthropics/knowledge-work-plugins, treats accounting ledgers as peers. It covers five of them: MYOB, NetSuite, QuickBooks, Xero and Zoho Books. Whichever one is connected runs the month-end close.

The close sequence stays the same across ledgers, and so does the close packet, the document that gets forwarded to accountants and lenders. What differs is the data each ledger supplies, so some inputs, such as a bank statement, may have to arrive as an upload or export. If Rosa switches among those five, she connects the new ledger and the close runs from it.